A team lead inherits several containers of agent memories on Amazon Bedrock from a colleague who moved to another project. She wants to know who or what made each one.

The Anthropic Terraform provider records this in `created_by`, a read-only attribute of `anthropic_beta_bedrock_memory_store`. It describes the caller that created the memory store, and it is null when no creator was recorded. Its nested schema has four actor types, each with its own read-only fields:

- `iam_user_actor` has `arn` and `iam_user_id`, the IAM user's unique ID.
- `person_actor` has `issuer`, the person's identity provider, and `subject`, the person's subject at that provider.
- `role_actor` has `arn` and `role_id`, the IAM role's unique ID.
- `root_user_actor` has only `arn`, the root user's ARN.

For a store where `created_by` is null, this attribute cannot answer her question.